**Decision Guide: Does the Cognito Forms Plugin for Claude Fit the Job?**

Four questions help a team decide whether to add the Cognito Forms plugin from the Claude marketplace.

**1. Is the plan eligible?** Pro, Team, and Enterprise are the plans on which the listing says it is available.

**2. Does the person doing the setup have the right access?** The connector can be set up only with Administrator access in the Cognito Forms organization, so a team should identify who holds that access before starting.

**3. Does the task match what the plugin claims to do?** According to its marketplace listing, a user can describe a needed form and build it instantly. The same user can then query submissions, pull files and documents, and change entries while responses arrive. The listing's own examples are a useful test: retrieving a signed document, checking on applications that are pending, and setting up a new intake form. Work that resembles one of these lies within the described scope.

**4. Do the listed tools cover the data involved?** The plugin names ten tools, grouped here by the word in each name:

| Word in the name | Tools |
|---|---|
| form | `get_forms`, `get_form_schema`, `set_form_availability` |
| entry | `get_entry`, `get_entry_views`, `get_entries_in_view`, `manage_entry` |
| file or document | `get_file`, `get_document` |
| feedback | `provide_mcp_server_feedback` |

The first two questions concern conditions that the Cognito Forms listing sets for availability and setup. The last two compare the team's task with the capabilities and tool names that the listing presents.